**Our finance lead wants to see what Claude Tag is costing us. Does she need to be an Owner?**

No. Spend for Claude Tag, Claude working in your Slack channels, appears on the Analytics page in claude.ai under Analytics › Claude Tag, and anyone who can view the Analytics dashboard can open it. She will see spend to date along with projected spend, a breakdown by channel, and a breakdown by kind of work. The page is read-only, so she can't change anything from there. Setting the organization spend limit or the per-channel limits happens on the Usage page under Organization settings › Usage, which an Owner changes.